**Decision guide: which MCP tunnel images need the forward proxy's CA?**

Use this guide when an MCP tunnel in Claude Enterprise connects to Anthropic through a forward proxy that intercepts TLS. An image whose connections are inspected must trust that proxy's certificate authority (CA), so you rebuild it with the CA inside. The candidates are `tunnel-client` and `tunnel-gateway`, the image that holds the setup component and the stack's own proxy, `mcp-proxy`. Rebuild as few as your case requires, because the added trust exposes tunnel tokens to the forward proxy.

**Question 1: What does the forward proxy inspect?** You either exempt the tunnel client, which hides the connect token, or let the proxy inspect all connections, which suits only a proxy that you trust with both the setup token and the connect token.

**Question 2: How does the install get its certificates?** It uses a setup token, or it uses your own certificates and no setup token.

| Inspection choice | Setup token | Own certificates, no setup token |
| --- | --- | --- |
| Tunnel client exempt | `tunnel-gateway` only | No image |
| All connections inspected | `tunnel-gateway` and `tunnel-client` | `tunnel-client` only |

In the "No image" case, there is nothing to build, and you move on to configuring the forward proxy.

**Question 3: Has the setup token already been revoked?** Revocation doesn't move a running install into the right-hand column. If the setup component created that install's CA, keep reading from the setup token column, because a later setup run can fail when the forward proxy's CA is missing. Such an install therefore needs a rebuilt `tunnel-gateway` under either inspection choice.